**The two regularities behind the staircase walk**

The staircase walk over Claude model tiers and effort settings depends on two measured regularities. First, cost rises with effort inside a single tier; this was measured in every row, although cost bands of different tiers can overlap. Second, quality rises with tier when effort is held fixed, which held in every measured pair. Where the second one bends, the walk mis-prunes, meaning it discards the wrong cells. Catching that error is part of the job of the registered confirm run.